All 348 original formulas and cross-sheet references survived when Claude added three quarters, Q1 2026 through Q3 2026, to every tab of a SaaS revenue model. The Legend tab, the cell comments left by the original author and the color coding conventions were preserved too. That result comes from the worked example in the Claude Academy use case "Understand and extend an inherited spreadsheet."